# Briefing: policy influence of the "State of Electronic Music" report

**Subject.** The "State of Electronic Music" report is an annual publication that documents, for policymakers, the cultural and economic impact of the UK's £2.4 billion electronic music sector. It comes from a partnership between the Night Time Industries Association (NTIA) and Audience Strategies, a small entertainment-industry company in Europe that uses Claude Enterprise.

**Government uptake.** Anthropic's case study of Audience Strategies reports that the Claude-assisted edition was directly cited in three local authority nightlife strategy documents. It was also referenced in parliamentary discussions on cultural spaces. The team had never before seen governmental engagement at that level.

**Reason given for the uptake.** The case study attributes the impact to the report's wider scope and diversity. Rufy Ghazi, the company's Music Research Lead and a DJ with a decade of industry experience, said, "We interviewed about 25 people, and extracting the right insights from all those transcripts simply wasn't possible without Claude." The case study says the team could therefore include more diverse voices than ever, particularly from underrepresented communities and emerging scenes.

**The partner's view.** NTIA CEO Michael Kill noted that broader representation adds to the report's credibility with policymakers. "The report now truly represents the full spectrum of the electronic music ecosystem," he said.

**Capacity for advocacy.** Founder David Boyle said that a late start and a compressed timeline would have stopped the 2025 project from being completed without Claude. He also said the team now has room to engage policymakers, speak at industry events, and work directly with stakeholders on implementing recommendations.